Better design, better implementation, and greater impact for people where humanitarian organizations operate all follow, in one practitioner's view, from using the sector's own learning well. The same practitioner holds that the sector consistently underuses what its work teaches it, and that AI can shift it toward drawing on those lessons consistently and efficiently. This assessment comes from Nayid Orozco of the humanitarian organization Prosper Global, speaking with Anthropic.